`Container`, a field of `anthropic.MessageNewParams` in the Anthropic Go SDK, takes a union, `anthropic.MessageCreateParamsContainerUnion`. The union has two variants. `OfContainers` holds an `anthropic.ContainerParams` value that loads Agent Skills, and `OfString` holds a container id for requests without skills. Neither variant is beta, and both are sent through `client.Messages.New`.

```go
// Variant 1: Agent Skills
withSkills := anthropic.MessageCreateParamsContainerUnion{
    OfContainers: &anthropic.ContainerParams{Skills: skills},
}

// Variant 2: container id, no skills
idOnly := anthropic.MessageCreateParamsContainerUnion{
    OfString: anthropic.String(id),
}
```